# Troubleshooting: Message Batch results in the Claude API

This entry applies to `GET /v1/messages/batches/{message_batch_id}/results` (beta API reference), which returns one line of results for each request in a Message Batch. First decide whether the retrieval call itself failed or whether an individual line lacks model output.

**The call returns HTTP 400.** Read `error.details.error_code` in the response body. This endpoint lists three codes, all with status 400:

- `claude_code_key_creator_not_member`
- `cmek_key_disabled`
- `organization_on_hold`

These are not the only possible failures. Like any method of the Claude API, the endpoint can also return the general HTTP errors.

**A line has `type: "errored"` in its result.** Processing of that one request failed, and the result is a `BetaMessageBatchErroredResult`. Its `error` field is a `BetaErrorResponse` with three parts: `type`, which is `"error"`; a second, nested `error`, which is a `BetaErrorObject`; and `request_id`, which is a string or null. The specific failure sits at `result.error.error`, two levels down.

That nested object is one of nine kinds: `BetaInvalidRequestErrorObject`, `BetaAuthenticationErrorObject`, `BetaBillingErrorObject`, `BetaPermissionErrorObject`, `BetaNotFoundErrorObject`, `BetaRateLimitErrorObject`, `BetaGatewayTimeoutErrorObject`, `BetaAPIErrorObject` or `BetaOverloadedErrorObject`.

**A line has neither a message nor an error.** Check `result.type`. The value `"canceled"` marks a `BetaMessageBatchCanceledResult`, and `"expired"` marks a `BetaMessageBatchExpiredResult`. In both cases the request was never attempted, and `type` is the only field in the result. The line is complete as it stands, and no error detail is missing from it.